"What hostname does Claude actually use for each of these?" A developer on a comic-book store's shopping assistant has two MCP servers behind in-house addresses and can't see where their Claude-facing names get defined.

In the Anthropic Helm chart for MCP tunnels on Claude Platform (research preview), the names come from `gateway.config.routes` in `values.yaml`. Each key turns into a subdomain of the tunnel domain. Each value is the address where the cluster reaches that upstream MCP server.

```yaml
gateway:
  config:
    routes:
      docs: http://docs-mcp.internal:8080
      search: http://search-mcp.internal:8080
```

Given this configuration, Claude finds the first server at `docs.<your-tunnel-domain>` and the second at `search.<your-tunnel-domain>`. One tunnel serves both. The developer can look up the tunnel domain on the tunnel's detail page in the Claude Console and substitute it into those hostnames.